`target_id` and `id` in the Anthropic Terraform provider's `anthropic_beta_claude_tag_bundle_target` data source both hold the Bundle Target's identifier, a String starting with `btgt_`. The first is a required argument and the second is a read-only attribute. A Bundle Target is one Bundle attached to one Slack channel or one Slack workspace. Attach Bundle and List Bundle Targets return this identifier. It is never the identifier of the channel or the workspace.

```hcl
data "anthropic_beta_claude_tag_bundle_target" "example" {
  bundle_id = "capp_..."
  target_id = "btgt_..." # not a channel or workspace identifier
}
```